The web search tool on Claude Platform, which supplies real-time web content with citations, accepts these 20 model IDs:

- Fable: `claude-fable-5-2`, `claude-fable-5-1`, `claude-fable-5`
- Mythos: `claude-mythos-5-2`, `claude-mythos-5-1`, `claude-mythos-5`, `claude-mythos-preview`
- Opus: `claude-opus-5-6`, `claude-opus-5-5`, `claude-opus-5`, `claude-opus-4-8`, `claude-opus-4-7`, `claude-opus-4-6`, `claude-opus-4-5-20251101`
- Sonnet: `claude-sonnet-5-6`, `claude-sonnet-5-5`, `claude-sonnet-5`, `claude-sonnet-4-6`
- Haiku: `claude-haiku-5-5`, `claude-haiku-4-5-20251001`

Dynamic filtering of results has a narrower scope: Claude 4.6 and later models and Claude Mythos Preview.